Code Review, Claude's reviewer for GitHub pull requests on Team and Enterprise plans, can be set to run automatically on a repository. In that case, opening a pull request or pushing to one can start a review. Drafts and forks are the exceptions. A push also doesn't always lead to a new review, because after some pushes Code Review keeps the earlier result.